**Placeholder in one event, blank in another**

Wei is an analytics engineer joining Claude Code telemetry tables for his employer, an online travel agency. His query filters on `plugin.name = 'third-party'` and finds session-start rows, but no install or skill rows at all.

Claude Code's OpenTelemetry events hide names in different ways. For plugins that are neither built in nor from official-tier marketplaces, the defaults are:

| Event | Default |
| :- | :- |
| `plugin_loaded` | `plugin.name` and `marketplace.name` are the literal string `third-party` |
| `plugin_installed` | both attributes omitted |
| `skill_activated` | both attributes omitted; `skill.name` is `custom_skill` |

Wei's query has to match the literal string on `plugin_loaded` and look for missing attributes on the other two events. If the administrator sets `OTEL_LOG_TOOL_DETAILS` to `1` on the exporting machines, all three events carry real names instead.